Instructions, database schema and the user's question can all reach Claude in a single message with the role `user`. With the Python `anthropic` package and a `client` created by `Anthropic()`, the Claude API request looks like this:

```python
response = client.messages.create(
    model=MODEL_NAME,
    max_tokens=1000,
    messages=[{"role": "user", "content": prompt}],
)
```

`MODEL_NAME` is set to `"claude-sonnet-5-5"`, and `prompt` is the whole Text to SQL prompt as one string. The Claude Cookbook's guide on converting natural language to SQL, published September 23, 2024, makes this call inside a function it names `generate_sql(prompt)`.